Setting `tunnel.tokenVersion` to any new value and applying the change restarts the pods of a Helm-installed MCP tunnel in Claude Enterprise. Use it when a secrets tool writes the connect token into the Secret. In that setup you keep the existing Secret, have the tool write the new token, and confirm that the Secret holds it before the restart. Afterward, wait until no old pod is left and each new pod is Ready.